An architecture firm's drawing-review tool uploads files to Claude Platform, then lets Claude call a measurement function that the Anthropic SDK's tool runner executes. An admin has already added a trace destination in the Claude Console. The model requests appear on the dashboard, yet the uploads and the measurement calls are absent.

That destination enables OpenTelemetry API tracing, which doesn't record this activity. Three categories belong to SDK tracing alone: client tools run by the tool runner, tools in a self-hosted sandbox, and other requests made from the SDK, such as uploading files. The fix is in the application code, where the developer installs the Anthropic SDK and registers a tracer provider. SDK tracing by itself requires no permission. With API tracing left on, both sets of spans (the steps of a request) land in one trace, covering uploads, client tools, and model runs.